After a contractor left, a florist network swapped out several secrets. The backup it's about to restore is older than that cleanup, and the developer worries that old doors will reopen.

With self-hosted Claude Managed Agents, three kinds of change need attention when the servers come back:

- **Encryption key:** if it was rotated since the backup, give the server both keys before starting it.
- **Server API key, on Docker Compose:** if it was replaced, first set `CMA_SERVER__API_KEY` to the new key in the `.env` file of the release that you're starting. Skip this and the old key works again.
- **Revoked keys:** a revocation made after the backup is one of the later changes that an administrator must redo, along with pausing agents again, once the servers run.